**A contractor left on Friday and we pulled their Google Cloud permissions. Is it safe to say nothing of theirs is still running in Claude Managed Agents?**

Not yet. On Claude Models on Google Cloud (Anthropic managed), which is the Claude API run by Anthropic and reached through your Google Cloud project, access is checked when a Claude Managed Agents session or deployment is created. It isn't checked while the work runs. Any session the contractor started keeps running after you revoke their access. A scheduled deployment (beta) that they created also continues, because it doesn't re-check its creator's access on each scheduled run. Review the sessions and deployments that the contractor's identity created and stop the ones you don't want. The same review applies when you rotate a service account.